Access for cloud credentials comes from the cloud's IAM, so narrowing or widening what Terraform can reach on Claude Models on Google Cloud (Anthropic managed) or Claude Platform on AWS is an IAM matter. Choosing where the Anthropic Terraform provider acts is a separate setting. On these two platforms, the provider block names an already existing workspace instead of supplying `organization_id`, and the workspace must be there before planning starts. The argument that names it is `workspace_id`.